**`manage_genomes.py list` and custom references**

`manage_genomes.py` is a script in the bio-research plugin's nextflow-development skill whose `list` command shows the available iGenomes reference genomes. It is useful when an organism is missing from the skill's genome mapping, in which case the genome has to be specified manually. The alternative is to hand nf-core custom reference files through `--fasta` and `--gtf`:

```bash
python scripts/manage_genomes.py list

nextflow run nf-core/rnaseq --fasta /path/to/genome.fa --gtf /path/to/genes.gtf
```